# Troubleshooting: a work or school account can't sign in to Claude's Microsoft 365 connector

**Symptom:** You try to connect Microsoft 365 to Claude with the account from your employer or school, and sign-in fails or never finishes. The connector is what gives Claude access to your SharePoint, OneDrive, Outlook, and Teams content.

**Check the option you picked.** If Claude offered **Personal account** and **Work or school account**, you need the second one. Neither option takes the other kind of account.

**Check the account you entered.** If nobody asked you which account to connect, confirm that you are signing in with your work or school account. A personal Microsoft account won't connect on a Team or Enterprise plan, because those Claude plans support work or school accounts only.

**Check your license and policies.** Verify that your Microsoft 365 license is active, and review the policies your organization applies to third-party apps.

**Watch for a loop.** Repeated verification requests from Microsoft, or being sent back to the sign-in screen, can mean that a Conditional Access policy is blocking the connection. Ask your Microsoft Entra administrator to read the Claude help center entry "Conditional Access is blocking the connection" at https://support.claude.com/en/articles/12542951-set-up-the-microsoft-365-connector#h_c7635fb6e2.

**Rule out the browser.** Try signing in from a different browser. Alternatively, clear cookies and cache in the one you were using and sign in again.